An account manager named Tomás has five messages to answer before lunch. One customer asks how a product works, another is upset about an outage, a third needs to hear that a release has slipped, a fourth wants a feature that will not be built, and the last disputes a charge. He wonders whether one tool handles such different replies.

The draft-response skill of Anthropic's customer-support plugin, in the anthropics/knowledge-work-plugins repository, covers all five. Its description says to use it when answering a product question, responding to an escalation or outage, delivering bad news like a delay or won't-fix, declining a feature request, or replying to a billing issue. In each case the skill has Claude draft a professional customer-facing response tailored to the situation and the relationship, so Tomás can use it for each message in turn.